# How to prepare documents for the ip-legal cold-start interview

The cold-start-interview skill in the `ip-legal` (IP Counsel) plugin of anthropics/claude-for-legal builds a practice profile partly from what a lawyer says and partly from the practice's own paperwork. These steps cover the paperwork.

**1. Gather the five kinds of document the skill asks for.** Claude is instructed to request:
- a portfolio list, or an export from an IP management system
- brand guidelines
- cease-and-desist (C&D) templates
- the enforcement playbook
- the open source (OSS) policy

**2. Pick a way to share each one.** File paths, Google Drive links and IP-management record IDs are all accepted.

**3. Expect the documents to be checked against what was said.** The skill tells Claude to read them and pull out the positions they actually take: enforcement thresholds, the approval chain, brand watch settings and OSS rules. Where the lawyer's stated position differs from what a template or playbook requires, Claude is to note the gap.

**4. Decide whether to share portfolio data now.** A portfolio export, or access to the IP management system, lets the skill seed the portfolio register at `~/.claude/plugins/config/claude-for-legal/ip-legal/portfolio.yaml`. Without either, the skill leaves a placeholder pointer that the portfolio tracker can fill in later.

**5. Plan to edit prose, not configuration.** The skill says the lawyer should never see a YAML config file. The intended result is a document about the practice, editable in plain English, and an experience like onboarding a sharp new paralegal who asked exactly the right questions.